**Briefing: distributed state rules for Zoom meeting data**

Engineers building high-volume Zoom meeting creation can find a reference architecture in the partner-built Zoom plugin, part of the GitHub repository anthropics/knowledge-work-plugins. The document, "Distributed Meeting Creation and Event Processing with Fallbacks", separates a command plane (REST APIs that create and update meetings) from an event plane (webhook ingestion and asynchronous projection). It sets three rules for state.

**Where state comes from.** In the document's words, "Meeting state is event-sourced or projection-based, not only request-response based." The reply to a REST call is thus one input among others, and the stored record, called a projection, is also built from events.

**What to persist.** To handle out-of-order events, the system should store `last_seen_event_ts` and the meeting's status transitions.

**What to forbid.** Monotonic transition guards keep a status from moving backward. The example given is that a meeting should not go from `ended` back to `in_progress`.

Those last two rules deal with events that arrive in the wrong order. An event that does not arrive at all is a separate failure with its own row in the document's fallback matrix, the table of primary responses and fallbacks. There, the primary response to a missing webhook event is to detect it via reconciliation lag. The fallback is a REST poll: the system pulls the meeting from the Zoom REST API and repairs the projection with the result.